A market research tool uses one lead agent that hands work to several helpers. For a single report, the developer starts the run with a different model and expects every participant to switch. The lead agent changes, but the separately created fact-checking agent keeps its old settings.

That is the defined behavior of multiagent sessions in Claude Managed Agents. Overrides passed through `agent_with_overrides`, the session-creation form that replaces parts of an agent's configuration for one session, apply to the coordinator (the lead agent) and to its `{type: "self"}` copies. Roster agents referenced by ID always use their own as-created configuration.

In the Python SDK's beta client:

```python
session = client.beta.sessions.create(
    agent={
        "type": "agent_with_overrides",
        "id": agent.id,  # the coordinator
        "model": "claude-opus-5-6",
    },
    environment_id=environment_id,
)
```

The coordinator and its self copies get `claude-opus-5-6`. The fact-checker, listed in the roster by ID, is outside the override's reach.